**Q: I've written plenty of simple Claude Code commands. What does one look like that chains a script, an agent and a skill?**

The command-development skill of the plugin-dev plugin (anthropics/claude-plugins-official) calls this a multi-component workflow, and its example is a four-phase review command:

```markdown
---
description: Comprehensive review workflow
argument-hint: [file]
allowed-tools: Bash(node:*), Read
---

Target: @$1

Phase 1 - Static Analysis:
!`node ${CLAUDE_PLUGIN_ROOT}/scripts/lint.js $1`

Phase 2 - Deep Review:
Launch code-reviewer agent for detailed analysis.

Phase 3 - Standards Check:
Use coding-standards skill for validation.

Phase 4 - Report:
Template: @${CLAUDE_PLUGIN_ROOT}/templates/review.md

Compile findings into report following template.
```

Phase 1 runs a lint script through inline bash, the exclamation mark and backticks syntax. Phase 2 launches the code-reviewer agent, phase 3 validates with the coding-standards skill, and phase 4 compiles the findings into a template. `${CLAUDE_PLUGIN_ROOT}` resolves to the plugin's absolute path, `$1` is the first argument, and `@` references a file.